**The geo used when an inference request doesn't specify one**

Inference requests through a Claude API Workspace can leave out the inference geo, and the Workspace then supplies a fallback of either `"global"` or `"us"`. Unless the Workspace was configured otherwise, the fallback is `"global"`. If the Workspace restricts its permitted geos to a list in `allowed_inference_geos`, the fallback has to appear in that list; with `"unrestricted"`, the membership rule doesn't apply. The fallback is set with `default_inference_geo` under `data_residency` in Create Workspace (`POST /v1/organizations/workspaces`).

```json
{
  "name": "Analytics",
  "data_residency": {
    "allowed_inference_geos": "unrestricted",
    "default_inference_geo": "us"
  }
}
```